**Checklist: updating explicit beta headers for Managed Agents memory stores**

Teams whose code sets beta headers explicitly need to sort their Claude Managed Agents calls into groups before adding memory stores, the beta feature that lets an agent keep text documents across sessions. Two header values are involved: `managed-agents-2026-04-01` and `agent-memory-2026-07-22`.

1. **Identify the platform.** On Amazon Bedrock, memory store requests carry `managed-agents-2026-04-01`, and `agent-memory-2026-07-22` should never be sent. Bedrock also differs in how the agent gets to its memory: the service runs memory tools for it, and no directory is mounted in the sandbox. Follow AWS's documentation for that setup and skip the next step.

2. **Swap the value on memory store calls.** On the Claude API, Claude Platform on AWS, and Claude Models on Google Cloud (Anthropic managed), a memory store call uses `agent-memory-2026-07-22`. Put it in place of `managed-agents-2026-04-01`. Appending it as a second beta is the mistake to avoid, because a memory store call that sends both values gets a `400` error.

3. **Leave session calls alone.** Session endpoints stay on `managed-agents-2026-04-01`. That includes the request that attaches a memory store to a session, even though a store is named in it.

4. **Keep the listing logic.** `GET /v1/memory_stores/{memory_store_id}/memories` acts identically whichever of the two headers accompanies it. The order of results is stable and defined by the server, and `path_prefix` and `depth` have the same effect, so code that consumes the list needs no change after the swap.

| Request | Amazon Bedrock | The other three platforms |
|---|---|---|
| Memory store call | `managed-agents-2026-04-01` | `agent-memory-2026-07-22` |
| Session call | `managed-agents-2026-04-01` | `managed-agents-2026-04-01` |